**Design note: what `POST` is used for in the Anthropic Rust SDK's plugin and telemetry methods**

A team wrapping `client.organization()` from the Anthropic Rust SDK cannot tell what a call does from its HTTP verb. On the plugin, plugin marketplace and telemetry destination resources, `POST` covers creating, updating and named actions, and the path tells them apart.

**Creating uses the collection path.** `plugins().create(PluginCreateParams)` posts to `/v1/organizations/plugins` and returns `Plugin`. `telemetry_destinations().create(TelemetryDestinationCreateParams)` posts to `/v1/organizations/telemetry_destinations` and returns `TelemetryDestination`.

**Updating uses the item path, shared with `retrieve`.** For `/v1/organizations/plugins/{plugin_id}`, `GET` is `plugins().retrieve(PluginRetrieveParams)` and `POST` is `plugins().update(PluginUpdateParams)`. Both give back a `Plugin`. For `/v1/organizations/telemetry_destinations/{destination_id}`, `GET` is `retrieve(TelemetryDestinationRetrieveParams)` and `POST` is `update(TelemetryDestinationUpdateParams)`, and each gives back a `TelemetryDestination`. A wrapper can therefore use one return type per resource for create, retrieve and update.

**Actions end the path with their own name and return a separate type.** There are three of these:

- `telemetry_destinations().test(TelemetryDestinationTestParams)` tests a destination with `POST /v1/organizations/telemetry_destinations/{destination_id}/test` and returns `TelemetryDestinationTestResponse`.
- `plugin_marketplaces().validate_archive(PluginMarketplaceValidateArchiveParams)` sends `POST /v1/organizations/plugin_marketplaces/validate_archive`.
- `plugin_marketplaces().validate_repository(PluginMarketplaceValidateRepositoryParams)` sends `POST /v1/organizations/plugin_marketplaces/validate_repository`.

The two validation methods take different params types and share one return type, `PluginMarketplaceValidationReport`, so a single function can process either result. Their paths contain no `{marketplace_id}`, whereas the path for `test` includes the `{destination_id}` of the destination being tested.